Lars is splitting the testing of a Zoom Phone integration among several testers and wants to know which feature areas are heavy and which are tiny.

The tag index in the Zoom plugin's Phone reference answers this. The Zoom plugin is a partner-built Claude plugin in anthropics/knowledge-work-plugins, and a tag is a named group of API operations. In its inventory of the Zoom Phone API, Outbound Calling is the largest tag with 24 operations. Users follows with 18, then Call Queues and Common Areas with 17 each, Shared Line Group with 16, Call Logs with 15, Auto Receptionists with 13 and Sites with 12. At the other end, Shared Line Appearance and SMS Consent have only 1 operation each.

With those numbers, Lars gives Outbound Calling to one tester and bundles the single-operation tags with other work.